**Briefing: Anthropic's "Cowork Workshop: Foundations" webinar**

**What it is.** "Cowork Workshop: Foundations" is an on-demand webinar from Anthropic's Cowork team. It runs for one hour and is presented as a hands-on introduction to Cowork.

**The product it introduces.** Anthropic describes Cowork as "the mode of Claude that goes beyond chat to delegate real, multi-step work." In that description, Cowork is a mode of Claude, and its purpose is delegation: a user hands over work that takes several steps.

**Who speaks.** Two speakers are featured. Amelia Pedone works in Customer Success at Anthropic, and Matt Piccolella works in Product at Anthropic.

**What the hour contains.** The Cowork team sets out three aims for the session:

1. Go from setup to a finished deliverable.
2. Show how to teach Claude the way a team works.
3. Walk through the tools that let Cowork gather context.

**Where the context comes from.** The third aim names three places from which Cowork's tools gather context: the tools a user already has, the user's browser, and the user's documents. A viewer of the webinar therefore sees how work is handed to Cowork and also how Cowork collects context from those three places.